# Before and after: moving a Rust call from `create()` to a stream

A release-notes generator built on the Anthropic Rust SDK (in beta, so minor releases before version 1.0 can include breaking changes) began with short replies. Its first version waited for the whole answer:

```rust
let message = client.messages().create(params).await?;
println!("{}", message.text());
```

`create()` hands back the finished message in one piece. The team later raised `max_tokens` to allow much longer notes, and that change called for a different method: the SDK returns an error for replies with a large `max_tokens` value unless they're streamed. The streaming method, `create_stream()` on `client.messages()`, delivers events as they arrive.

The rewritten version looks like this:

```rust
let mut stream = client.messages().create_stream(params).accumulate().await?;
while let Some(event) = stream.try_next().await? {
    if let Some(text) = event.text_delta() {
        print!("{text}");
    }
}
let message = stream.final_message().await?;
println!("\n{} output tokens", message.usage.output_tokens);
```

Three things changed. The terminal now shows text while Claude produces it, because each event that carries a text delta is printed immediately. The `accumulate()` call, placed after `create_stream(params)` and before `.await`, has the stream assemble the message alongside the events. And `final_message()` gives back that complete message, so fields such as `usage.output_tokens` remain available just as they were with `create()`.

For the headless build, where nobody watches the output, the team dropped the loop altogether:

```rust
let params = MessageCreateParams::builder()
    .model(Model::ClaudeOpus5_6)
    .max_tokens(64_000)
    .messages([question])
    .build();
let stream = client.messages().create_stream(params).accumulate().await?;
let message = stream.final_message().await?;
```

The interactive build also needed a way to stop early. In this SDK, dropping the stream cancels it, and any other unfinished request is cancelled the same way.